`window.sortTable(field)` is the global click handler for the sortable table in the build-dashboard skill, part of the data plugin in Anthropic's anthropics/knowledge-work-plugins repository. Each header cell is styled `cursor:pointer` and calls it with the column's field. A newly clicked column sorts descending, and another click on the sorted column switches between `'asc'` and `'desc'`. The active header shows ▲ when ascending and ▼ when descending.

```javascript
window.sortTable = function(field) {
    if (sortCol === field) {
        sortDir = sortDir === 'asc' ? 'desc' : 'asc';
    } else {
        sortCol = field;
        sortDir = 'desc';
    }
```